MCP tool search, which loads MCP tool schemas on demand, is off by default on three kinds of Claude Desktop on 3P deployment. They are Microsoft Foundry, a Claude apps gateway whose policy has `code` settings, and any provider other than **Gateway** that is configured with a custom base URL, unless that URL is at Amazon's or Google's own host. Claude Desktop also turns off Claude Code's other experimental beta features on these deployments, apart from the provider's Auto mode review and the per-turn control and thinking values.